**Two of our machines behave differently with `claude --bare`. One still seems to get background tasks and MCP servers. Did something change between versions?**

Compare each machine's Claude Code version against v2.1.286. Before that release, bare mode's limits on a running session held only partly:

* An interactive `--bare` session connected the same MCP servers that a normal session would.
* Every `--bare` session sent system reminders, the notes Claude Code adds alongside prompts and tool results.
* Background tasks stayed available.

From v2.1.286 on, a bare session connects only MCP servers supplied on the command line, for example with `--mcp-config`. Claude receives no system reminders and can't run background commands or background subagents. A machine showing the looser behavior is likely on an older version.